**New to this. If I use Claude through the Google managed option, who do I ask for a higher quota, and whose invoice do I get, Anthropic's or Google's?**

Google Cloud's, on both counts. For Claude Models on Google Cloud (Google managed), the offering that's part of Agent Platform, rate limits and quotas are managed by Google Cloud. Its "Quotas for Anthropic Claude models" page explains how to request an increase. The invoice comes from Google Cloud as well, and Google Cloud governs how data is handled.

Look up prices on Google Cloud's Generative AI pricing page. What you pay also varies with the endpoint type you call: global, multi-region or regional. For Claude 4.5 and later models, the multi-region and regional types cost 10 percent more than global.